A workspace Owner at a research consultancy on a Claude Enterprise plan has been asked by colleagues to let Claude take notes in their Google Meet calls. Before promising anything, he wants to know whether the plan alone is enough.

It may not be. Claude Meetings, announced in beta on November 12, 2026, is rolling out on Team and Enterprise plans, but while it is in beta it isn't available to some organizations. Anthropic names three cases among them: organizations with zero data retention (ZDR), those with a HIPAA-ready configuration, and those with customer-managed encryption keys (CMEK). The list is introduced with "including", so it may not cover every exclusion. He should check whether his organization uses any of the three; if it does, Claude Meetings is unavailable to it during the beta.